`/regulatory-legal:policy-redraft`, a skill in the regulatory-legal plugin of Anthropic's claude-for-legal repository, drafts a proposed marked-up policy change that closes a regulatory gap. One of its required inputs is the text of the rule, which it accepts in three forms. The first is output from the plugin's `policy-diff` skill, where the rule has already been extracted and tagged. The second is a fetched regulation, whose source is noted with a provenance tag. The third is rule text pasted by the user, which is tagged `[user provided]`.